A gym chain gave its class-scheduling lead agent two helpers with deliberately narrow tools. Under the old `coordinator` type, those two were the only agents it could call, and the developer wants that to stay true after the upgrade.

The newer `multiagent_20261001` type in Claude Managed Agents (beta) is looser by default. `subagents.inline_agents` lets the lead delegate to agents it defines itself, which run on its model with all its tools. Disabling that restores the listed-only behavior for delegation. Dynamic workflows, the background runs of many agents, have their own `inline_agents` switch and do not use the roster. With workflows on, that switch is disabled too and the helpers are listed a second time:

```python
multiagent = {
    "type": "multiagent_20261001",
    "subagents": {"type": "enabled",
                  "predefined_agents": [rooms.id, trainers.id],
                  "inline_agents": {"type": "disabled"}},
    "workflows": {"type": "enabled",
                  "predefined_agents": [rooms.id, trainers.id],
                  "inline_agents": {"type": "disabled"}},
}
```

The block is sent whole in one `agents.update()`.